Two versions of a program are said to fail the same way on bad input, and a support engineer, tired of bugs that vanish silently, wants to know whether such a claim was ever tested. In Anthropic's code-migration-kit-with-claude-code repository, the toml 0.10.2 run, a Python-to-TypeScript migration, has a case where it was tested and failed. The inventory row for encoder.py:197 claimed that the translated code "misbehaves identically". The audit round labeled "skeptic round 1" marked that claim FALSE. Python raises a `TypeError` at line 188 of encoder.py, whereas a JavaScript `for...in` loop silently does nothing in the same situation. One side stops with an error and the other carries on without a signal. Because the behaviors differ, the audit concluded that the divergence must carry a `TODO(port)` marker, a comment flagging the porting difference, in the translation.